`block-time-off` is a skill in the Appointment Booking for GoHighLevel plugin from the Claude marketplace. It blocks hours or days in a GoHighLevel calendar so that nobody can book them, and it can also change an existing block or remove it. Each of these happens after approval. Its description says to use it when someone says block, close or take off time, "I am away," on vacation or holiday.